If Claude's Support team can't see or refund a subscription charge, the place of purchase may be the reason. App Store charges are outside the team's reach, because Apple handled the payment and alone reviews and issues the refund, deciding at its discretion whether to grant it. This is the situation for every plan paid for on Claude for iOS, where the purchase goes through the Apple App Store.